**Beginner question: a teammate just asked for a connector in claude.ai. What does the Activity Feed log for that?**

It logs an `admin_request_created` activity. Your teammate is the actor, and `request_type` is `enable_connector`. The activity doesn't name the connector, so it tells you who asked but not what they asked for. Reading the feed takes a key with `read:compliance_activities` or `read:org_audit`.

To see which connectors current members have asked for, call `GET /v1/organizations/connector_requests` in the Admin API's Connectors API. A Compliance Access Key with `read:compliance_org_data` can read it while the Compliance API is on. It is a Claude Enterprise beta, unavailable with HIPAA readiness enabled, and needs the `anthropic-beta: ce-connectors-2026-09-16` header.